A volunteer treasurer for a sports club writes a script that builds a dues sheet, then reads the file back to confirm the totals. Every calculated cell comes back empty, even a simple sum.

Anthropic's xlsx skill, in the anthropics/skills repository, explains why. The Python package openpyxl writes formulas as strings with no cached values. Loading with `data_only=True` reads only cached values, so on a file that openpyxl just wrote it returns `None` everywhere. The fix is to run the skill's recalculation script first, which has LibreOffice compute the formulas and puts their values into the file:

```bash
python scripts/recalc.py output.xlsx
```

After that, `load_workbook` with `data_only=True` has values to read. One case can still look empty: according to the skill, a formula whose result is `""` also reads back as `None`.